**Q: Claude Commerce Agents backend needs a token to call our platform. Where does it go?**

Keep it beside the caller's identity, with the session, and never with the model. The backend guide in Anthropic's anthropics/commerce-agents repository distinguishes two kinds of credential. A per-customer token has two possible homes: a subclass of the session context, or a store that your host fills at sign-in and the backend reads by customer id. A service credential is simpler, since you pass it to the backend's constructor. In both cases the backend, which translates your systems into records for the shopping agent or merchant agent, holds what it needs to call your platform for that principal.